**Q: How big a change can ultrareview handle, and will I find out only halfway through that mine is over the limit?**

You find out up front. Ultrareview, Claude Code's research preview cloud code review (`/code-review ultra`), checks the diff before any review work runs. By default, a branch review can include up to 500 changed files and 8,000 changed lines, though those exact values can change.

If your branch exceeds them, the refusal names the limits currently in effect, the size of your diff, and the files with the most changed lines. Claude Code refuses an oversized pull request in the same way, giving its file and line counts, but that message has no per-file breakdown.